**Where does fallback logic for refusals live?**

*We're designing for `stop_reason: "refusal"` on the Claude API. One engineer says that retrying on another model is purely our app's job. True?*

That covers only one of two options. A refused request can be retried on a fallback model server-side, or in your application's own client code.

A `refusal` means that Claude declined to respond. It arrives in the body of a successful Messages API response, not as a 4xx or 5xx error, so client-side handling starts from a check on `stop_reason`. Read `stop_details` on that response before retrying.

One exception applies: if the request enables Resumable Messages, which are in beta, follow that feature's steps for `refusal` in place of the standard handling.